**Q: If I reinstall the Claude app on our Slack Enterprise Grid, I assume I'll have to redo all our Claude Tag settings and link it to our Claude organization again?**

Neither should be needed, as long as you install over the existing app and don't uninstall it first. Installing over the top is what carries your existing settings over. The pairing, meaning the link between Slack and your Claude organization, also survives the reinstall. Afterward, mention `@Claude` anywhere: a reaction and a normal reply mean you're finished. The exception is a reply saying the workspace isn't set up, which tells you the pairing has to be redone.